# Lab: discovering which hosts a Managed Agents sandbox needs

This exercise starts a Claude Managed Agents cloud sandbox with no network access and opens it in steps. It uses the Python SDK and assumes a `client` and an existing `agent`. The feature is in beta (header `managed-agents-2026-04-01`).

**Step 1: start closed.** `limited` networking with no further fields allows no hosts. The session takes the environment's ID as a string.

```python
environment = client.beta.environments.create(
    name="host-discovery-closed",
    config={"type": "cloud", "networking": {"type": "limited"}},
)

session = client.beta.sessions.create(
    agent=agent.id,
    environment_id=environment.id,
)
```

Anything attached to the session (files, memory stores, GitHub repositories) remains usable in this state.

**Step 2: read the refusals.** When the sandbox sends a request on port 80 or 443 to a host that is not allowed, the response is a 403 naming that host. Note each name and decide whether the task requires it.

**Step 3: open registries if they were blocked.** Create a second environment under its own unique, descriptive name:

```python
environment = client.beta.environments.create(
    name="python-dev",
    config={
        "type": "cloud",
        "networking": {"type": "limited", "allow_package_managers": True},
    },
)
```

Sessions started with this `environment.id` can reach the package registries and code hosts.

**Step 4: list the remaining hosts.** Every other destination goes into `allowed_hosts` within `networking`, for example `"allowed_hosts": ["api.example.com"]`. Entries are bare hostnames or wildcard patterns such as `*.example.com`, with no scheme, port or path. A listed host also becomes available to the `web_search` and `web_fetch` tools.